Gardeners at a landscaping firm send Claude photos of diseased leaves. Each photo makes the firm's screening service fail on `block["file_name"].lower()`, while spreadsheets pass without trouble.

The service is an AI security server for Inference hooks, a Claude Enterprise-only feature, and it met a normal case: an image arrives as an `attachment` block whose `file_name` and `text` are both `null`. Content block fields can be `null` whenever the value isn't known. The exceptions are few: `type` on every block, `text` on a `text` block, and `content` and `is_error` on a `tool_result` block. Everything else, including `tool_name`, `media_type`, and `size_bytes`, needs a guard. In Python:

```python
if block["type"] == "attachment":
    name = (block.get("file_name") or "").lower()
    text = block.get("text") or ""
```

A typed model of the blocks should mark those other fields as nullable.